Two weeks have passed since Terrence, who sells commercial solar installations, sent a proposal to a warehouse owner, and no reply has come. He has a follow-up half written, but it sounds like every other nudge he has ever sent.

For writing of this kind, the Humantic AI plugin for Claude provides the `sales-email` skill. It either writes a sales email from scratch or rewrites one, and in both cases matches the message to the person who will receive it. The situations it covers include first-pitch emails, rewrites of an existing draft, replies, follow-ups after silence, and a single message addressed to several stakeholders. Terrence's case fits two of these, since he has a draft to rework and a prospect who has gone quiet. He gives Claude the draft, names the warehouse owner and asks for a rewrite.